**Our MCP tunnel's page in claude.ai shows a Beta badge and we're running a release older than 3.0.0. Will the Claude Enterprise tunnel checks apply to us?**

They won't at that release. A **Beta** badge marks a research preview tunnel, as does a **Beta token** or a page with no **Connect tokens** section. For such a tunnel, the Claude Enterprise checks (verifying the connection, testing with a tool call, and finding where a request failed) apply only on release 3.0.0 or later.

On an earlier release you have two options: follow the "Upgrading from research preview" procedure, or contact your Anthropic account team. Once the install is on 3.0.0 or later, the instructions apply to it.